One rewritten turn near the start of a conversation, made in your own code, can invalidate the `thinking` blocks of every assistant turn after it. A developer using a Claude model with preserved thinking can sidestep that by leaving the history untouched and letting the API trim it, since on those models thinking blocks are never invalidated by server-side context management. The Claude API's beta context editing feature, requested with the `context-management-2025-06-27` header, is server-side.